How often does Claude Code reach for each tool? Tobias, who maintains his company's monitoring dashboards, wants that number next to his other graphs. The plugin-dev plugin in anthropics/claude-plugins-official answers with a metrics collection example in the advanced reference of its hook-development skill. A hook is a script tied to a Claude Code event, and this one sends a counter to a monitoring system:

```bash
#!/bin/bash
input=$(cat)
tool_name=$(echo "$input" | jq -r '.tool_name')

# Send metrics to monitoring system
echo "hook.pretooluse.${tool_name}:1|c" | nc -u -w1 statsd.local 8125

exit 0
```

The counter has the form `hook.pretooluse.${tool_name}:1|c`. Because the tool name from the hook input is part of the metric name, each tool gets its own count. The line is piped to `nc -u -w1 statsd.local 8125`, which names the host `statsd.local` and port 8125. The script then exits 0.